Identical request code can succeed on Claude Fable 5 and fail with a 400 on Claude Fable 5.1 or 5.2; likewise it can run on Claude Opus 5 and be refused by Claude Opus 5.5 or 5.6. Claude Mythos 5.1 and 5.2 and Claude Sonnet 5.5 and 5.6 refuse it as well. The difference lies in the model, not in a Claude API-wide rule: only some models let a request require a tool call. The setting at issue is `tool_choice` with type `tool`, or with type `any` as shown here.

```json
"tool_choice": {"type": "any"}
```